Calls that sandbox code makes with a partner organization's credentials escape the agent's tool settings, approvals and budget, and malicious code in the sandbox can send data to that organization. Such keys can still be present after the main migration of a `limited` Claude Managed Agents (beta) cloud sandbox, since its six steps skip API keys whose owner the session's organization, the one running the session, has chosen to trust. A separate job moves their leftover Claude API calls out and removes the keys, exactly as for the session organization's own. The owners in question are called trusted organizations.